**Q: I like exhaustive matches that raise on anything unexpected. OK for workflow run results?**

Use fallback branches instead, since two value sets can grow in Claude Managed Agents (beta). On `workflow_run.status_ended`, branch on `result.type` first, and treat an unfamiliar value as a run that ended some other way. Within an `error` result, an unfamiliar `result.error.type` is a generic failure, and `result.type` remains `"error"`. The `message` beside it is a short server-written sentence holding no content from the run, so logging it is safe.

In Python, with `result` as a parsed dictionary:

```python
KNOWN = {"timeout_error", "program_error", "thread_limit_error", "unknown_error"}

def outcome(result):
    if result["type"] == "error":
        err = result["error"]
        print(err["message"])
        return err["type"] if err["type"] in KNOWN else "generic failure"
    if result["type"] in ("completed", "stopped"):
        return result["type"]
    return "ended some other way"
```